A channel's Claude's access table in the Claude Tag admin console is the resolved result of inheritance. It unions the access bundles (sets of connections and repositories bound to a place) from the channel, its Slack workspace and the organization-wide root, then shows every connection and repository the channel ends up with, each labeled with its origin. An admin can read it directly instead of working out what passes down. The table covers the channel's shared work, so members' own connectors aren't listed.